"Which of our customers does this record concern?" is a question that a platform offering Enterprise Frontier Safeguards (EFS) may face with Safety Cases and with Access Transparency records on Claude Platform. A log kept at request time can help answer it. Each entry pairs two values: the customer's user profile ID, which was sent in the `anthropic-user-profile-id` header, and the `msg_...` message ID, logged for every response that has one.